**Reading the `linked_billing_required` error code**

`linked_billing_required` comes back from the Claude API when an organization that Anthropic has limited to billing customers sends a request it would pay for itself. It belongs to Linked billing, a beta feature of Claude Platform OAuth. Two request shapes trigger it for such an organization: one with no `billing_policy` in the body, and one whose `billing_policy` has `bill_to` set to `"self"`. On `/v1/messages`, the code appears in `error.details.error_code`. An organization under this limit has to bill the customer.